**Contributor file uploads combined with "Anyone with the link"**

Contributor is a Claude Team and Enterprise access level for changing an artifact's shared data, and some artifacts allow Contributors to upload files. When such an artifact is shared with "Anyone with the link," uploading is open to almost anyone signed in to your organization who has the link. That includes people you added as Viewer or Commenter. People outside your organization can't upload as Contributors, and they can't open files that Contributors upload.